Some organizations tell members through their own system whether a request for a higher spend limit was granted. Anthropic also emails the member on approval or denial unless told otherwise, so that member would hear the outcome from both places. The Claude Enterprise Admin API, available in public beta to Enterprise-plan organizations with usage credits enabled, lets the caller turn off Anthropic's email when resolving a spend limit increase request. The setting to pass on the approve or deny call is `suppress_notification: true`.